**Q: I've heard Zoom splits its MCP servers by product, with Whiteboard handled separately. Is that how the Claude plugin treats it?**

That matches. The `zoom-general` skill in the partner-built Zoom plugin for Claude (anthropics/knowledge-work-plugins) notes that Zoom's docs indicate a model of product-scoped MCP servers, giving Meetings, Team Chat and Whiteboard as examples. It adds the caution that Zoom-hosted MCP access is evolving. For routing, the skill treats `zoom-mcp` as the parent MCP entry point and sends Whiteboard-specific MCP requests to `zoom-mcp/whiteboard`, the skill for AI-driven Whiteboard workflows over Zoom Whiteboard MCP.